**Q: Does the Zoom plugin's screen share sample just use the original aspect for every kind of share? That's how I remember it.**

Not for every kind. When a share starts, the `ScreenShareManager` example for the Zoom Video SDK on Windows, in the partner-built Zoom plugin in Anthropic's knowledge-work-plugins repository, picks the video aspect from the share type. `ZoomVideoSDKVideoAspect_Original` is the default. For `ZoomVideoSDKShareType_Camera`, a camera share (second camera), it switches to `ZoomVideoSDKVideoAspect_PanAndScan`, with the comment that a camera share might benefit from pan-and-scan:

```cpp
ZoomVideoSDKVideoAspect aspect = ZoomVideoSDKVideoAspect_Original;
if (type == ZoomVideoSDKShareType_Camera) {
    // Camera share might benefit from pan-and-scan
    aspect = ZoomVideoSDKVideoAspect_PanAndScan;
}
```

The `type` value comes from `getShareType()` on the share action, and the chosen `aspect` is passed to `subscribeWithView`.